**My offboarding script fires the Claude Admin API's remove-member call and ignores errors. Once it's sent, the person is out, aren't they?**

Only if the request succeeded. When a request that removes access fails, the access stays in place, so check the outcome of each one. With the Anthropic Python SDK, confirm the result before marking the person as offboarded:

```python
import anthropic

client = anthropic.Anthropic()

removed_user = client.organization.users.remove("user_01WxYzAbCdEfGhJkMnPqRsTu")

print(f"id: {removed_user.id}")
```

In a Claude Console organization, run this with an `org:admin` access token in `ANTHROPIC_AUTH_TOKEN` and with `ANTHROPIC_API_KEY` unset, because the SDK sends the API key when both are set. The same check applies to every access-removing request in the script, such as removing a member from a workspace.